**Starting a test without SSO or an identity provider**

A Claude Team or Enterprise organization with no single sign-on, no verified domain, and no identity provider is enough to begin end-to-end testing of a connector's Enterprise Managed Auth support. Of the two kinds of identity assertion (the signed token Claude exchanges for an access token), only one works in such a bare organization, so builders should begin with it. That kind is Claude-issued, shown as **Claude-issued** under **Identity source** in the auto-connect setup.